Tokens that change or expire can be handled in a Claude Code plugin by a script that gets a fresh token and prints JSON headers. In this `get-headers.sh` example, the fetch command is a placeholder:

```bash
#!/bin/bash
TOKEN=$(get-fresh-token-from-somewhere)

cat <<EOF
{
  "Authorization": "Bearer $TOKEN",
  "X-Timestamp": "$(date -Iseconds)"
}
EOF
```

The authentication reference in the plugin-dev toolkit's mcp-integration skill connects the script to a Model Context Protocol (MCP) server entry through the `headersHelper` field: `"headersHelper": "${CLAUDE_PLUGIN_ROOT}/scripts/get-headers.sh"`.